**Data analyst, first week with agents:** "My plan is to hand a Claude Managed Agents session a spreadsheet and get a cleaned version back. Do I need one service for sending it in and another for getting the result out?"

One service covers both trips. The Files API, found under `client.beta.files` in the SDK, lets you upload files to use as session resources, meaning inputs attached to a session. It also lets you download what the agent produced. The download side has a condition: it covers files that the agent wrote to `/mnt/session/outputs/`, so have the agent save the cleaned spreadsheet in that directory.

In the TypeScript SDK, the two directions look like this:

```ts
await client.beta.files.upload({ file });  // input goes in
await client.beta.files.download(id);      // output comes back
```